To get a morning production report automatically from Claude for Manufacturing, an Anthropic plugin, the user has to schedule it, because a plugin has no way to wake itself. A scheduled task in Cowork or in Claude Code's own scheduling is pointed at "run the morning production report for yesterday", as `shared/scheduling.md` details. The run asks no questions, is idempotent, and goes ahead even when the previous night's export is missing, noting this at the top. This unattended workflow is Chain 3, the morning plant pulse.